When a person takes part in an Anthropic interview, survey, or research study (Anthropic Interviewer, for example), more than the answers is collected. Anthropic also gathers account data associated with the participant, any metadata tied to the survey or study, and metadata about the participation itself, with session identifiers and timestamps as examples. Together with the responses, these items are known as Study Participation Data.